**`Prompt is too long` on Claude Code v2.1.305**

`Prompt is too long` normally means the conversation plus attached files exceeds the model's context window, but on Claude Code v2.1.305 it can be misleading. With many MCP tools and a direct connection to the Anthropic API, the message can hide an unrelated 400 or 422 error from the API. Update Claude Code to v2.1.306 or later to see the original error.